**Finish copying before the agent's first tool call executes**

No tool should run in a self-hosted sandbox until that session's files are in position. For a developer on Claude Managed Agents (beta), this sets the sequence when preparing a sandbox: look up the file references saved in the session's `metadata`, fetch what they point to, such as an object at an S3 path, and only then let tools execute. The location that must hold the staged files by that point is the working directory.